A farm-management app exposes functions for irrigation, livestock records, equipment logs and seed orders. Its developer wrote a keyword matcher that rebuilds the function list for each message, so Claude sees only what seems relevant. Every rebuild costs the app its cache hits.

The matcher is the cause. On the Claude API, modifying tool definitions invalidates the entire prompt cache: tools, system and messages.

The tool search tool is what fits when tools should load on demand without breaking the cache. The developer keeps a few always-loaded tools and caches them with `"cache_control": { "type": "ephemeral" }`. The others are deferred with `defer_loading`, which keeps them out of the system-prompt prefix. Claude discovers a deferred tool through tool search when a farmer's question calls for it, and the definition arrives as a `tool_reference` block in the conversation history. The cached prefix stays as it was, and the matcher can be removed.